When test requests have gone to a new workspace and you want to see whether anything reached your storage, open the Google Cloud Storage bucket and go to your organization's folder. For Enterprise Frontier Safeguards (EFS), in beta on Claude Models on Google Cloud (Anthropic managed), the setup check depends on spotting newly arrived objects there. The location within that folder is `safeguards-data/slab/`.